**My pinned `mcp` version has no `streamable_http_client`. What's the minimum?**

*I'm wrapping an internal MCP server as custom tools for a Claude Managed Agents self-hosted sandbox, in Python, and my lockfile is a bit old.*

You need `mcp` 1.24 or later. That version renamed `streamablehttp_client` to `streamable_http_client`, so this import depends on it:

```python
from mcp.client.streamable_http import streamable_http_client
```

Upgrade with `pip install "anthropic[mcp]" "mcp>=1.24"`. Both halves of the Managed Agents (beta) setup use the import to connect to the MCP server: the script that declares the server's tools on the agent, and the worker that serves them.